**Pasting a server's JSON configuration into Claude Code**

A Model Context Protocol (MCP) server's documentation may label the HTTP transport with the specification's term instead of `http`. You can copy such an entry unchanged into `.mcp.json` or `~/.claude.json`, or pass it to `claude mcp add-json`. Claude Code reads both spellings in the `type` field as the same transport, because `streamable-http` is an alias of `http`.